# Worked Example: Reading One Claude Tag Bundle Credential

List Bundle Credentials, a beta Claude Tag organization endpoint in the Claude API, returns the credentials that a Bundle holds. Here is the single entry from the `data` array of its example response:

```json
{
  "id": "apc_01SvpyRQK3nN6eH9uhRA7n1q",
  "allowed_hosts": [
    "api.example.com"
  ],
  "auth": {
    "headers": [
      {
        "name": "Authorization"
      }
    ],
    "type": "bearer"
  },
  "bundle_id": "capp_011CZkZjLP1cWxj5EtMmdgbq",
  "created_at": "2026-12-09T18:00:00Z",
  "display_name": "Internal billing API",
  "last_used_at": null,
  "path_prefixes": [
    "/api/v1/"
  ],
  "read_only": false,
  "type": "bundle_credential",
  "updated_at": "2026-12-09T18:00:00Z"
}
```

The entry has eleven fields. Four of them identify it: `type` is `"bundle_credential"`, `id` begins with `apc_`, `bundle_id` holds a Bundle identifier, and `display_name` is a readable label.

Two fields are arrays of strings. `allowed_hosts` contains `api.example.com`, and `path_prefixes` contains `/api/v1/`. The boolean `read_only` is false in this entry.

Three fields concern time. `created_at` and `updated_at` hold timestamps, while `last_used_at` is null, so code that parses the entry has to accept a null there. The `created_at` field also sets the order of the list: credentials come back newest first, which means a credential created after this one would be listed ahead of it.

The remaining field is `auth`. Its `type` is `"bearer"`, and its `headers` array has one element, `{"name": "Authorization"}`, which gives the header's name and no value. That matches the endpoint's rule that no secret is returned.